One slow or missing system should weaken only its own part of a client review prep document and leave the rest intact. To get that result, Claude reads every connected data source in parallel, starting once it has confirmed which household it is working on. A data source served by two overlapping systems, for example two portfolio platforms, does not go out with the others until the advisor says which system is the book of record for that data. This is how `/pre-meeting` works in Claude for Financial Advisors, Anthropic's plugin for advisors.